Enterprise Frontier Safeguards (EFS) brings Access Transparency with it. When EFS is enabled for a Claude Platform workspace, Access Transparency turns on for that workspace and stays on permanently. Its job is to record the occasions when Anthropic personnel access covered data. Recording may not begin at once: for up to 2 hours after it turns on, Access Transparency might capture nothing.